Priya leads the transformation team at a logistics firm that has just deployed Claude, and three people have volunteered to help their colleagues get going. She has to pick one for the dispatch department. What she is filling is the champion role from Claude Academy's playbook for rolling out Claude across an organization: a champion is an enthusiastic adopter who drives peer adoption in a team.

The playbook gives her three tests. A good champion is a power user who already gets value from AI tools, and those tools can be Claude or something else. The person is willing to build and experiment on behalf of the team. Admins also trust the person to help gather departmental feedback and surface blockers. A dispatcher whose experience comes from another AI tool is therefore still a candidate, provided the other two tests are met.